# Key phrases in Rakuten's account of agentic work

Yusuke Kaji, Rakuten's General Manager of AI for Business, used several distinctive phrases in his Q&A with Anthropic on Claude Managed Agents, a suite of composable APIs for building and deploying cloud-hosted agents at scale. Each entry below gives a phrase and the claim he attached to it.

**"AI-nization."** This is Rakuten's company-wide AI strategy. Kaji's assessment had two halves: "AI-nization is tough, but it is a required step to fully realize the potential of agentic systems." He acknowledged the difficulty and still treated the step as necessary.

**"Marginal returns to intelligence."** The phrase appears in what Kaji called Rakuten's biggest learning. That learning began as a hypothesis, which he said the company validated through its journey: getting the most from these returns requires a company to completely transform the way it works.

**"Systems around us."** Kaji used these words for how Rakuten regards AI agents. He said, "We do not see AI agents as future colleagues or competitors. They are systems around us." In practice, he explained, Rakuten integrates its agents with Slack, Microsoft Teams, and its own Kanban-style task system, where users create tasks and assign them to agents.

**"The cost of coordination."** This is one side of a historical parallel. Kaji argued that reducing the cost of coordination is the reason the modern corporation was invented. Rakuten believes, he said, that AI agents will do the same thing for innovation, meaning they will reduce its cost. The claim about agents is a belief about the future, stated on Rakuten's behalf.